**My audit report shows only one group for a workspace, though the team uses several models plus batches. Where are the rest?**

They most likely have no override. The workspace list endpoint of Claude Platform's Rate Limits API returns only overrides by default, so a group that is absent inherits the organization-level limit. To see inherited values, query the organization endpoint or add `include_inherited=true`. In Python:

```python
client = anthropic.Anthropic()

rate_limits = client.organization.workspaces.rate_limits.list(
    "wrkspc_01JwQvzr7rXLA5AGx3HKfFUJ",
    include_inherited=True,
)
```

With that flag on, absence means something different: either the group doesn't apply to the workspace, or the organization has no limit set for it. A model group applies when the workspace can access at least one of its models. The call needs Admin API credentials.